Claude for Microsoft 365 is an Office add-in that opens Claude in a pane beside the file a user is editing. That file can be an Excel workbook, a Word document, or a PowerPoint presentation. In Claude for Government, the add-in is in early access. An agency that wants it requests access by contacting its Anthropic representative.